# Test plan: a Python wrapper around the MCP connector

**Scope.** The wrapper sends Claude Messages API requests to `claude-opus-5-6` through the MCP connector (beta) with `betas=["mcp-client-2026-09-15"]`, then pins the server's tool list for a second request.

**Fixtures.** Type the inputs with `BetaRequestMCPServerURLDefinitionParam` and `BetaMessageParam` from `anthropic.types.beta`. The server entry has `"type": "url"`, a `url`, the `name` `example-mcp` and an `authorization_token`.

**Code under test.**

```python
def blocks(response, kind):
    return [b for b in response.content if b.type == kind]

def pin(listing):
    return [
        {"name": t.name, "description": t.description,
         "input_schema": t.input_schema}
        for t in listing.tools
    ]
```

**Cases.**

1. *Position independence.* Feed `blocks` one response that opens with `mcp_tool_listing` blocks and one that doesn't. Both must yield the right blocks, because selection goes by `type` and never by `content[0]`.
2. *Server field names.* Assert that the wrapper reads `server_name` from `mcp_tool_use` blocks, which also hold `id`, `name` and `input`. For `mcp_tool_listing` blocks and for the `mcp_toolset`, it must use `mcp_server_name`.
3. *Result parsing.* Given an `mcp_tool_result` with `"is_error": false` and `content` of `[{"type": "text", "text": "Hello"}]`, the wrapper returns `Hello`. It should also check each inner block's `type`, since `content` includes `image` blocks when you get images from MCP tools, which takes `mcp-client-2026-11-21`.
4. *Pinned entries.* Take the listing from the first response and pass it to `pin`. Every entry must have `name`, `description` and `input_schema`, and the name must be the bare `echo`, as the server lists it, without `example-mcp` added. The output goes in the toolset's `tools` field on the second request.